Before creating anything in his team's workspace, a platform engineer named Rafael wants to know which files define the analyst in the assistant-ui Managed Agents quickstart (anthropics/claude-quickstarts) and whether he can review first.

The command is `ant apply`, which needs the `ant` CLI 2.0 or later:

```bash
brew install anthropics/tap/ant
ant apply agents environments
```

It reads the agent from `agents/spreadsheet-analyst.md`. That file's frontmatter holds the model and tools, including bash set to `always_ask` (each command waits for approval) and the `show_chart` custom tool, and its prose is the system prompt. The sandbox comes from `environments/spreadsheet-analyst.yaml`: cloud, open networking, pandas preinstalled. The command shows the plan, creates both resources once Rafael approves, and records their IDs in `claude-lock.json`, which the app reads.